`Invalid API key · Fix external API key` in Claude Code sometimes continues with a description of the header value, such as:

```text
Invalid X-Api-Key header value from ANTHROPIC_API_KEY: it contains a line break at character 41 (120 characters on 2 lines).
```

When a description like this follows `Fix external API key`, the API never saw the key. Claude Code detected a character that HTTP headers can't carry and halted the request before anything was sent. The value of `ANTHROPIC_API_KEY` is what needs fixing.